Gluing two numbers together as text gave a florist delivery app's developer `30041` where sample events show `300401`. The value is `type_uid`, set on every Security posture activity from Anthropic's Compliance API when it is mapped to the Open Cybersecurity Schema Framework (OCSF) 1.6.0, an open schema for security events.

No activity field supplies `type_uid`. It is calculated as `class_uid * 100 + activity_id`. For `org_security_control_attestation_updated` activities, `class_uid` is `3004` (Entity Management), so the arithmetic gives:

| `action` | `activity_id` | `type_uid` |
| --- | --- | --- |
| `attested` | `1` | `300401` |
| `changed` or `renewed` | `3` | `300403` |
| `cleared` | `4` | `300404` |
| `lapsed` | `11` | `300411` |
| Any other value | `99` | `300499` |

Swapping the string join for multiplication and addition fixes the single-digit cases.